A maintainer faces a list of automated complaints on a pull request that renames an attribute and converts old stored values. She needs to tell expected complaints from real problems.

The Anthropic Terraform provider's `breaking-changes` job plans the base branch's state under the head, the pull request's provider. A missing state upgrader therefore shows as `rejected` at the `live` stage, with an error about reading or upgrading state. The job also gives the head the base's configurations, so a changed type, shape or name is reported however good the migration is.

REVIEW.md tells reviewers to match every finding to the declared change by resource type and path, and to report any finding that is left over. The evidence that a migration works is what the pull request shows, not this job, so she judges the migration by its test and the Terraform runs it describes.